**Q: We trace our Claude calls with OpenTelemetry through the Anthropic PHP SDK. Can I see the category of a refusal in the trace?**

Yes. Version 1.21.0 of the Anthropic PHP SDK, released on 2026-12-14, added the refusal category to the client's OpenTelemetry spans, so upgrade to that version or a later one to get it.

The release included two unrelated API additions that may matter if you also administer the organization. It added `allow_on_chats_and_sessions` to Project tag keys, and it added reporting of automatic approvals of spend-limit increases.